Priya maintains a browser-based tutoring app, and she wants each student's camera feed to show up inside a box on her page. An older snippet she copied calls a method that her teammate says she should drop. The video-rendering guide for the Zoom Video SDK for Web settles it. That guide belongs to the video-sdk skill of the partner-built Zoom plugin for Claude, kept in Anthropic's knowledge-work-plugins GitHub repository. Its first key point is to render with `attachVideo()` and never with `renderVideo()`, because `renderVideo()` is deprecated. `attachVideo()` resolves to an element that Priya appends to a container herself:

```javascript
const videoElement = await stream.attachVideo(
  currentUser.userId,
  VideoQuality.Video_360P
);
document.getElementById('my-video-container').appendChild(videoElement);
```

Here `stream` comes from `client.getMediaStream()` after joining, and `currentUser` comes from `client.getCurrentUserInfo()`.